Reviewers sent back Oren's search-indexing proposal with two complaints. Another team had tried something similar earlier and he hadn't mentioned it, and the whole document argued for a single option.

Two additions to his design-doc prompt in Claude Cowork address these complaints. First, he asks explicitly for prior art, meaning earlier work on the problem. Claude then searches his wiki and past RFCs (requests for comments) so the doc cites what has been tried before. Second, he requires two or three approaches, which yields a real trade-off table rather than a sales pitch for the first idea. The phrases "Look up prior art and architecture constraints" and "two or three approaches with trade-offs" do this work in the prompt.